**Q: I want an aggressive, early deadline for hedged Claude API requests so the backup attempt kicks in fast. Any downside?**

The downside is cost. With hedging, a second attempt starts at the deadline and you keep whichever attempt finishes first, so every task still running at that moment pays for a second attempt. The extra cost grows with the share of tasks that reach the deadline, and an earlier deadline puts more tasks in that group. Use your recorded task durations to see what share a candidate deadline would catch. Cancelling the slower attempt once the other one finishes lowers the charge for those tasks. Whatever deadline you choose, hedge only operations that are safe to run twice.